The founder of a three-person startup chats with her team in one tool, keeps plans and notes in a second, and runs the app's back end on a third. She wants Claude to work in all three places.

If those tools are Slack, Notion and Supabase, the Claude Marketplace has a plugin for each, a plugin being a connection from an app to Claude. The Slack plugin sends messages, creates canvases and fetches Slack data. The Notion plugin connects a Notion workspace so that it can search, update and power workflows across tools. The Supabase plugin manages databases, authentication and storage. She can add them from claude.com/marketplace, where all three sit among the "Most popular" plugins.